Search a Python codebase for `beta.prompt_caching` when Claude API calls start breaking on an attribute lookup. Any match is a call written in the old style, often left over from before an SDK upgrade or copied from a stale example:

```python
client.beta.prompt_caching.messages.create(**params)
```

Remove those two segments and keep the same parameters:

```python
client.messages.create(**params)
```

Prompt caching needs no beta prefix, and this edit clears the error that reads `AttributeError: 'Beta' object has no attribute 'prompt_caching'`.